**Which file types get MIP labels read in Inference hooks? Do I need to send content first?**

For file checks (beta) in Claude Enterprise Inference hooks, Anthropic reads Microsoft Purview Information Protection labels from four kinds of file: Word, Excel, PowerPoint, and PDF.

You don't need to enable **Send file content** for this. That switch decides whether the whole file is added to the file frame that your AI security server receives. Label reading happens on Anthropic's side, directly from the file's own bytes, and it works with the switch on or off. The outcome reaches you in the frame's `sensitivity_labels.type` field. Kinds of file that Anthropic doesn't read labels from, such as images and text files, report `not_applicable` there.